**I'm new here. What is Claude Science made of? I keep seeing "plugin," "skill" and "connector" and can't tell them apart.**

Claude Science, which you turn on inside Claude, is a set of plugins. A plugin is the package, and it can bring two kinds of things with it: skills and connectors.

A skill is a set of instructions. Claude loads it when a task calls for those instructions. A connector is what lets Claude use an outside service. So the skill tells Claude how to go about a task, the connector gives it access to a service beyond Claude, and the plugin is how either one arrives.